A Git view that refreshes on its own, paired with a commitment to ask before changing anything in the repository: those are the two behaviors one Claude marketplace listing promises. According to that listing, the display of the repository's Git history next to the chat keeps itself current, and no change is made to the repository without asking. The plugin described is Branchline.